**Q: Our company is on a Claude Enterprise plan and people keep getting tips and feature emails from Anthropic. Is there an organization-level control for that?**

Yes. Enterprise plan organizations have a setting called "Email updates from Anthropic." It controls whether Anthropic sends members of the organization the emails meant to help them get more from Claude, which include new features, tips, and occasional offers. The setting is on by default, which is why your members receive these emails without anyone having enabled them. An Owner or Primary Owner can switch it off or back on. It doesn't cover everything Anthropic sends: account, security, and billing emails continue either way. The setting also isn't available for every Enterprise organization.